A startup's technical cofounder has a prototype AI agent that works well in demos, but she wants to hear from companies that already run agents for real users at volume. She also cannot commit to a fixed viewing time.

Anthropic offers an on-demand webinar on this topic, titled "Production-Grade Agents on Claude Sonnet 5: Live with Zed and ClickHouse." It looks at how Zed and ClickHouse run real agentic workloads on Claude Sonnet 5, in production and at scale. Because it is on demand, she can watch when her schedule allows.

The speakers are Neel Chotai, a backend engineer at Zed; Ryadh Dahimene, who works in AI/ML Product at ClickHouse; and Musa Mohannad, from Applied AI at Anthropic. The webinar's page is at https://claude.com/resources/webinars/production-grade-agents-on-claude-sonnet-5-live-with-zed-and-clickhouse.